**`compaction_control` replaces the history with one summary message**

`compaction_control` is a parameter of `client.beta.messages.tool_runner` in the Anthropic Python SDK (0.74.1 or later). When it triggers a compaction, the whole conversation history is cleared and a single message remains, holding a summary in `<summary></summary>` tags. In the support-ticket run of the Claude Cookbook tutorial "Automatic context compaction" (November 24, 2025), the message count dropped from 31 to 1 at the first compaction and from 15 to 1 at the second. This is SDK-based compaction; for Opus 4.6, server-side compaction is recommended.

```python
runner = client.beta.messages.tool_runner(
    model=MODEL,
    max_tokens=4096,
    tools=tools,
    messages=messages,
    compaction_control={
        "enabled": True,
        "context_token_threshold": 5000,
    },
)
```